Blank space is all that follows the "[Thinking...]" label in a mortgage-comparison calculator, although the final answer streams normally. The developer suspects a bug in the event loop, but the request simply never asked to see the reasoning. In the Claude API's `thinking` parameter, `display` defaults to omitted on Fable 5/5.1/5.2, Mythos 5/5.1/5.2, Opus 4.7+ and Sonnet 5+, which leaves the thinking text empty. A summary of the reasoning is opt-in. In the Python SDK:

```python
with client.messages.stream(
    model="claude-opus-5-6",
    max_tokens=64000,
    thinking={"type": "adaptive", "display": "summarized"},
    messages=[{"role": "user", "content": "Compare a 15-year and a 30-year loan"}]
) as stream:
    for event in stream:
        if event.type == "content_block_delta" and event.delta.type == "thinking_delta":
            print(event.delta.thinking, end="", flush=True)
```

On Claude Opus 5.6 and Claude Sonnet 5.6, the summary arrives only once its thinking block finishes.